**MCP Inspector: extensions and Server Cards**

The MCP Inspector, the reference tool for testing and debugging Model Context Protocol (MCP) servers, goes beyond the base protocol. It supports five official extensions: MCP Apps, Skills, Tasks, Events and Enterprise-Managed Authorization. MCP Apps are rendered in the Inspector's web client. In addition, the Inspector reads Server Cards (SEP-2127), which it uses to import, compare and check HTTP servers.